For months, a weather-summary service has kept Claude model names in a hand-edited config file. A developer replaces the file with a startup check that first fetches the available models and then looks up the one that the service is set to use. The first call works and the second is denied.

Claude Platform on AWS authorizes the two Models routes with different AWS IAM actions, which are permissions in the `aws-external-anthropic` namespace. `GET /v1/models` requires `ListModels`, and `GET /v1/models/{id}` requires `GetModel`. Holding one does not grant the other, so the service's role needs both:

```text
aws-external-anthropic:ListModels
aws-external-anthropic:GetModel
```

When the developer later looks for these calls in CloudTrail, both are classified as Data events, the category for high-volume data-plane operations, and not as Management events.